Waiting for automatic activation is not the only way to get Claude's reference material on the Messages API and Claude Managed Agents (beta). A developer can call up the `claude-api` Agent Skill directly wherever it is installed. Adding a subcommand such as `migrate`, or some prose, is optional. The command to type is the skill's name preceded by a slash:

```text
/claude-api
```